**Adding EC2, Lambda, ECS, or Compute Engine to an identity entry**

*Sessions need to talk to Lambda through our self-hosted Agent Proxy's AWS identity. Is that forbidden outright, or is there something to do first?*

There's a step to do first. Services that manage VMs or deploy or run code, such as EC2, Lambda, ECS, and Compute Engine, can go into the `allowed_hosts` of a cloud identity entry (`aws_credentials` or `gcp_access_token`) only after you've limited the identity itself. Apply the AWS permission limits or the Google Cloud role limits to the proxy's identity, then list the hosts.

Also make sure the identity can't manage VMs or deploy or run code in any account or project holding the proxy, its identity, its secrets, a runner, or the orchestrator.